The `wage-hour-qa` skill belongs to the employment-legal plugin in Anthropic's claude-for-legal GitHub repository, where it handles jurisdiction-aware wage/hour and employment questions. It tells Claude to end each answer with a next-steps decision tree, meaning a set of options for what to do after the answer. The tree follows what the plugin's CLAUDE.md configuration lays out under `## Outputs`. The skill divides the work in one line: "The tree is the output; the lawyer picks."